**A transcript upload that omits `If-None-Match`**

Consider a `s3:PutObject` request to `transcripts/*` in an Enterprise Frontier Safeguards (EFS) bucket on Amazon S3. It uses `"aws:SourceIdentity" = "anthropic-efs-transcripts"`, sets `s3:x-amz-server-side-encryption` to `aws:kms`, and names the bucket key's full ARN in `s3:x-amz-server-side-encryption-aws-kms-key-id`. Without `If-None-Match` it still isn't allowed, because `Null = { "s3:if-none-match" = "false" }` must hold too. With the header present, S3 rejects the write if the object name is already taken. The Terraform statement behind these rules, readable in the review copy, is `TranscriptsWritesNamingTheKey`.